**Q: What do XML tags actually do in a Claude prompt?**

They work as delimiters, which are markers that show where one section of text ends and another begins. Each pair of opening and closing tags forms a container that holds one distinct portion of the prompt and keeps it apart from the rest. When you wrap the different content sections this way, Claude has an easier time understanding how the prompt is structured. A debugging prompt, for instance, can hold two containers:

```
<my_code>
...code to debug...
</my_code>

<docs>
...reference documentation...
</docs>
```

The code sits in one container and the documentation in the other, so the two never blur together.